`workspace_rate_limit` is the `type` of the entry that comes back after setting or clearing workspace limits with `POST /v1/organizations/workspaces/{workspace_id}/rate_limits/{rate_limit_id}` in Claude's Rate Limits API (Admin API). The entry describes the group that was updated and matches the shape of a single item in the workspace list endpoint's `data` list. Its `limits` array shows the overrides the workspace holds on that group once the change is made. A limiter type that the request cleared is left out, and the array is empty if no overrides are left.